**Q: The Adspirer Search Ads plugin comes with a whole list of skills, and I'm new to this. Is there one that decides which of the others handles my request?**

That role belongs to `adspirer-search-agent`. Within the Adspirer Search Ads plugin for Claude, this skill coordinates paid-search tasks for Google and Microsoft and routes the work to the focused Adspirer skills. The plugin's more specialized skills include `adspirer-search-campaigns` for planning and creating campaigns and `adspirer-search-creative` for ad copy. While it coordinates, `adspirer-search-agent` also preserves brand context. Approval comes before changes are made, so the routing does not skip your sign-off on modifications.